Querying the current period last is the order the merchant agent in Anthropic's anthropics/commerce-agents repository should follow when comparing the same series across two periods. Two such series carry one name, so just the most recently read one can be displayed in `present_metrics`. The current period is presented there, and the comparable's figures are written in the text, labeled with their period. Series returned under distinct names can both be presented. This guidance is part of the `performance-insights` skill.